**When a Slack discussion has to become a deliverable**

Teams often finish a conversation in Slack and still need something usable out of it: a status memo, a ticket, a customer reply, an outline for planning, a record of the decision, or a web page people can open. Claude Tag covers this need. The user says which deliverable they want, and Claude generates it and posts or links it in the thread. Such an output, whether document, page, chart or file, is what Claude Tag calls an artifact, in contrast to a chat reply.